**Worked Example: How Sim Francisco Polls a Synthetic City**

Sim Francisco took second place at Anthropic's Claude Opus 4.8 Build Day hackathon in June 2026. The steps below trace how it was assembled and tested.

**Step 1: Create the population.** The system draws 10,000 synthetic residents from US Census data. Every resident has demographics, a personal history and a worldview, occupies a place on the city map and responds to news in real time.

**Step 2: Verify the backend.** Claude Opus 4.8 wrote the whole front end and back end and checked the backend's behavior end to end. The team paired Claude with a verifier and an adversarial agent to produce a backend matching San Francisco's real demographic distributions.

**Step 3: Ask a question.** The system polls the full synthetic electorate, neighborhood by neighborhood.

**Step 4: Compare with real outcomes.** These forecasts ran on models with an October 2023 knowledge cutoff.

| Vote | Forecast | Actual | Gap |
|---|---|---|---|
| 2024 presidential vote, Democratic share | 81.3% | 83.8% | 2.5 points |
| San Francisco Prop A, March 2024 | 70% | 70.38% | 0.38 points |

It also tracks prediction markets like Kalshi and Polymarket within a couple of points.

**Step 5: Reduce the cost.** One inference call per resident proved expensive. According to builder Tejas Prabhune, Claude ran an evolutionary clustering algorithm it created itself and grouped residents into about 300 representative personas. Inference became 10 to 100 times cheaper with the same accuracy against Kalshi, Polymarket and historical results. The team accordingly advises against settling for the first approach that works, especially an expensive one.

Anthropic states that Sim Francisco is an independent hackathon project using election forecasting as an example, and that this is not an Anthropic endorsement of AI-simulated election predictions as a use case.